# How to Test What a Compaction Summary Keeps (Python)

Compaction on the Claude API (the `compact_20260112` context edit, beta `compact-2026-01-12`) condenses earlier turns into a summary, and the process is lossy. A small probe test shows what was lost.

**1. Collect the summaries.** Save the content of each `compaction` block that the API returns during the run. Test this text, not the agent's context at the end of the run, which can include reads made after compaction fired.

**2. Pick the last summary.** When compaction fires several times, the final summary covers the most history.

**3. Write probes.** Each probe is a `(question, answer_key, expected_survive)` tuple. Mix high-level facts central to the task with obscure specifics.

**4. Search and count by group.**

```python
# summaries: saved text of each compaction block, in order
summary_text = summaries[-1]

probes = [
    ("Which model organism is the shortest-lived vertebrate used in aging research?",
     "killifish", True),
    ("In the appendix Table A5, what is the I-squared heterogeneity value "
     "for the NAD+ precursor intervention?", "61", False),
]

results = []
for question, answer_key, expected_survive in probes:
    survived = answer_key.lower() in summary_text.lower()
    results.append((question, answer_key, expected_survive, survived))

hl_survived = sum(1 for _, _, e, s in results if e and s)
hl_total = sum(1 for _, _, e, _ in results if e)
ob_survived = sum(1 for _, _, e, s in results if not e and s)
ob_total = sum(1 for _, _, e, _ in results if not e)
print(f"high-level {hl_survived}/{hl_total}, obscure {ob_survived}/{ob_total}")
```

The Claude Cookbook ran this pattern with six probes in its tutorial of March 20, 2026. All 3 high-level facts appeared in the summary (keys `18`, `killifish` and `60`). None of the 3 obscure specifics did (keys `61`, `55` and `0.72`), and each of those was a value from an appendix table cell in a file that the agent had read.